# How to archive a workspace with curl on the Claude API

These steps use Archive Workspace, a beta method of the Claude API's organization API, at `api.anthropic.com`.

**1. Set two environment variables.** Put the ID of the workspace in `WORKSPACE_ID` and your key in `ANTHROPIC_API_KEY`.

**2. Send a POST with no body.** The command passes the key as a bearer token and declares an empty body with `Content-Length: 0`.

```bash
curl https://api.anthropic.com/v1/organizations/workspaces/$WORKSPACE_ID/archive \
    -X POST \
    -H 'Content-Length: 0' \
    -H 'anthropic-version: 2026-10-21' \
    -H "Authorization: Bearer $ANTHROPIC_API_KEY"
```

**3. Confirm the result.** Success is HTTP 200 with a `BetaWorkspace` object, the API's representation of a workspace. Its `type` is `"workspace"`, its `id` looks like `wrkspc_01AbCdEfGhJkLmNpQrStUvWx`, and `archived_at` holds a timestamp such as `2024-11-01T23:59:27.427722Z`.

**4. Read the nested settings if you need them.** The response contains two nested objects besides `tags`, shown here as an excerpt with example values:

```json
{
  "data_residency": {
    "allowed_inference_geos": "unrestricted",
    "default_inference_geo": "global",
    "workspace_geo": "us"
  },
  "inference_data_privacy": {
    "human_review": { "type": "disabled" },
    "safeguards_storage": { "type": "internal" },
    "transcripts_storage": { "type": "internal" }
  }
}
```

Under `data_residency`, the example's three values are plain strings: `"unrestricted"` for the allowed inference geos, `"global"` for the default inference geo, and `"us"` for the workspace geo. Under `inference_data_privacy`, each of the three entries is an object with its own `type`. Human review is `"disabled"` in the example, while safeguards storage and transcripts storage are both `"internal"`.